Anthropic's Enterprise AI Transformation Guide argues that the real transformation from AI goes deeper than task automation. According to the guide, AI-first organizations make better decisions faster, experiment continuously, and unlock insights buried in decades of institutional knowledge. It adds that these organizations "turn every employee into a power user and every process into an opportunity for innovation."